Error handling for the Claude Messages API needs a way to tell whether a 429 means too much traffic or an exhausted monthly spend cap for the organization's usage tier, since both arrive as `rate_limit_error`. A person reading the spend-cap message sees it begin "You have reached your API usage limits" and state when access resumes. Code can inspect `error.details.error_code`, which in the spend-cap case equals `enforced_spend_limit_reached`:

```json
"details": { "error_code": "enforced_spend_limit_reached" }
```